**Worked example: writing one row after a pass**

Suppose a team is speeding up a ticket-summarizing workload on the Claude API with a measured latency search, in which many candidate changes ("levers") are compared on an eval. A pass has just finished. A pass runs a set of configurations over the same tasks, interleaved, and always includes the baseline, which is the current setup. One lever, a changed effort setting, now needs its row in the options table, which holds one row for each lever looked at under this header:

`Option | What it moves | Status | Result: seconds, quality, cost | Note`

**Option and What it moves.** The first cell names the lever and the second says what it acts on.

**Status.** Four values are allowed: kept, dropped, can't tell and not tried. This lever ran, so "not tried" is ruled out. A word such as "promising" is not a status, so the team picks from the other three and writes "kept".

**Result.** With made-up numbers, say the baseline took 10 seconds in this pass, the lever took 8, and an earlier pass had put the baseline at 11. The ratio uses the baseline from the lever's own pass, giving 8 / 10 = 0.80, and the 11 is ignored. The cell opens with 0.80 and its interval, then gives quality, then cost per task.

**Note.** The team records the route by which the lever was measured. If the change is a trade, gaining seconds at the expense of something else, the same cell states what is given up.